**Design note: a viewer for Claude Tag Bundle Domains**

This note covers an internal screen that displays one Bundle Domain, the network rule of a Claude Tag Bundle, fetched from the Claude API's beta Get Bundle Domain endpoint.

*Layout.* The screen has two panels that follow the shape of Anthropic's example response. The first shows `action`, an object whose `type` field is displayed as the rule's verdict; the example has `{"type": "allow"}`. The second shows `match`, with one row for each of its fields: `condition`, `hosts`, `methods`, `path_patterns` and `ports`.

*Test fixture.* We use the example rule, an allow rule with `read_only` set to `false` and this `match` object:

```json
{
  "condition": null,
  "hosts": ["example.com"],
  "methods": ["GET", "HEAD", "OPTIONS"],
  "path_patterns": ["^/docs(/|$)"],
  "ports": [443]
}
```

The fixture exercises three cases. Four of the fields are arrays, so rows must render lists. The port is a number, while hosts, methods and patterns are strings. The `condition` row must cope with `null`.

*Failure states.* The viewer branches on `error.details.error_code` from the response body rather than on the status, because the endpoint's four listed codes all arrive as HTTP 403. They are `api_key_scope_missing`, `claude_tag_writes_not_enabled`, `compliance_configuration_restricted` and `organization_level_scoped_api_key_required`, and the screen prints whichever one it receives. A fallback state handles the Claude API's general HTTP errors, which this method can also return.